**We have three Claude Code plugins in one marketplace that all need the same MCP server config. Can each one just point up a level at a shared file with `..`?**

No. Claude Code won't read an MCP or LSP server file whose path has a `..` part. You'd get a `path not read` message, and each plugin would load without the servers that file defines.

The supported way to share one server file between plugins in the same marketplace is a symlink: link the file into each plugin, following the marketplace symlink rules. Each plugin then names the file in its manifest or marketplace entry with a path that starts with `./` and has no `..`, such as `./servers/x.json`.